A dashboard engineer at a hotel chain has sent off a slow query and holds an identifier for it. She needs to check whether it has finished, collect the rows, and handle every outcome.

In the Snowflake SQL API v2, as described by the snowflake-api skill's reference in Anthropic's claude-tag-plugins repository, one endpoint both polls status and fetches results:

```
GET /api/v2/statements/{handle}
```

`{handle}` is the statement's handle. The query parameters are `partition`, a 0-indexed integer selecting a chunk of the result that is omitted for partition 0, and `requestId`. The status code tells her what happened:

- `200`: data is returned.
- `202`: the statement is still running.
- `422`: the statement failed.
- `404`: the handle is unknown or expired.

Her loop polls again on `202`, reads rows on `200`, and stops on `422` or `404`.